**I moved a job from `claude -p` over to the Claude Agent SDK in TypeScript, same prompt text, and it behaves differently. What did I miss?**

One thing that changed is the system prompt, because the two have different defaults. `claude -p` uses the Claude Code system prompt by default. The Claude Agent SDK does not: with no `systemPrompt` set, it uses a minimal prompt that handles tool calling and leaves out the rest, including the security and safety instructions.

To match the CLI's behavior after migrating, set the `claude_code` preset, which is the prompt the CLI uses:

```typescript
options: {
  systemPrompt: { type: "preset", preset: "claude_code" }
}
```

The Python equivalent is `system_prompt={"type": "preset", "preset": "claude_code"}`.